**Decision guide: choosing a Cowork plugin by job function**

Plugins are bundles that tailor Claude, inside Anthropic's Cowork, to a kind of work. Anthropic says they suit any use case, and that their particular strength is fitting Claude to specific job functions like sales, legal, and financial analysis. The job to be done is therefore a practical way to choose among the 11 plugins that Anthropic open-sourced when plugin support arrived. All 11 were built and used by Anthropic's own team: Productivity, Enterprise search, Plugin Create/Customize, Sales, Finance, Data, Legal, Marketing, Customer support, Product management, and Biology research.

**If the job is one of the three Anthropic singled out,** a plugin exists for each: Sales, Legal, and Finance.

**If a launch is approaching,** choose Marketing. It manages launches, and it also drafts content and plans campaigns.

**If incoming issues need sorting,** choose Customer support, which triages issues, drafts responses, and surfaces solutions.

**If the question is what to build next,** choose Product management. Prioritizing roadmaps is one of its three listed tasks, alongside writing specs and tracking progress.

**If the work is in biology,** choose Biology research, which searches literature, analyzes results, and plans experiments.

**If two plugins seem to overlap on writing,** look at what is being written. Content points to Marketing, responses point to Customer support, and specs point to Product management.

**If no listed plugin matches the job,** use Plugin Create/Customize to make a new one from scratch.